Community Funding NZ, All Too Human's plugin for searching New Zealand community grant funders, includes feedback tools for its users. They can report how an application went, suggest a funder that the database is missing, or flag a detail that is wrong. Everything submitted through these tools is reviewed by a person before it changes anything.